`exitHandlerScript` is a Swift string of injectable JavaScript in the iOS JS bridge patterns of the partner-built Zoom plugin (Anthropic's knowledge-work-plugins repository). It waits for the `zoomCampaignSdk:ready` window event, checks that `window.zoomCampaignSdk` exists, and only then assigns `window.zoomCampaignSdk.native` an object with two members, `exitHandler` and `commonHandler`. Each member exposes a `handle` function.

```swift
let exitHandlerScript = """
window.addEventListener('zoomCampaignSdk:ready', () => {
  if (window.zoomCampaignSdk) {
    window.zoomCampaignSdk.native = {
      exitHandler: { handle: function() { window.webkit.messageHandlers.zoomLiveSDKMessageHandler.postMessage('close_web_vc'); } },
      commonHandler: { handle: function(e) { window.webkit.messageHandlers.commonMessageHandler.postMessage(JSON.stringify(e)); } }
    };
  }
});
"""
```